**Decision guide: checking a Windows Zoom Video SDK join against the reference example**

The partner-built Zoom plugin in Anthropic's knowledge-work-plugins repository includes a Windows C++ example named "Session Join Pattern". Compare a program with it at these checkpoints, in order.

**Is the delegate class complete?** The delegate is the class, derived from `IZoomVideoSDKDelegate`, that receives SDK callbacks. All of the interface's pure virtual methods must be implemented. If some are missing, add them with empty bodies, as the example does for `onCommandReceived`, `onCloudRecordingStatus`, `onSessionNeedPassword` and `onUserShareStatusChanged`. The `onSessionLeave(ZoomVideoSDKSessionLeaveReason reason)` overload also needs a body.

**Did initialization succeed?** `CreateZoomVideoSDKObj()` should yield a non-null `IZoomVideoSDK*`. After a `ZoomVideoSDKInitParams` struct is filled, `initialize(params)` should return `ZoomVideoSDKErrors_Success`. When either check fails, the example exits without trying to join.

**Did the join call return a session?** `joinSession(context)` takes a `ZoomVideoSDKSessionContext` whose `sessionName`, `userName`, `token` and `sessionPassword` have been set, with the JWT as the token. Its result is an `IZoomVideoSDKSession*`. The example treats null as failure and prints "joinSession returned null".

**Is a message loop running?** If no callbacks arrive, check this loop. According to the example, callbacks never fire without a Windows message loop.

```cpp
MSG msg;
while (!g_exit) {
    while (PeekMessage(&msg, NULL, 0, 0, PM_REMOVE)) {
        if (msg.message == WM_QUIT) {
            g_exit = true;
            break;
        }
        TranslateMessage(&msg);
        DispatchMessage(&msg);
    }
    std::this_thread::sleep_for(std::chrono::milliseconds(10));
}
```

The global `g_exit` flag ends the loop once `WM_QUIT` appears. The 10 millisecond sleep keeps the loop from busy-waiting.